The spreadsheets, documents and notes that staff bring to Claude on a Team or Enterprise plan mostly fall under the organization's existing rules already. What adoption adds is a record of staff questions and Claude's replies, which raises its own questions: whether it trains models, who can see it, how long and where it is kept, and what changes when other tools are connected. That record is the conversation history.